Suppose a conversation is still in progress when an app migrates to Claude Opus 5.6, and the migration alters one of its tool definitions. If that would fail the prefix check (the test that `system`, `tools`, and messages ahead of a thinking block are unmodified), one path is to let the conversation end on its existing model with no migration changes applied. The other path has the API discard the mismatched blocks, using a beta header and the `block_binding` setting's `"drop_block"` value.